**User flips my app from "draft" to "review" mode. Where do the new instructions go if `system` has to stay frozen?**

Put them in `messages`. On Claude models with preserved thinking, such as Claude Fable 5.1 and Claude Opus 5.6, a prefix check compares the content before each returned thinking block, and changing `system` invalidates all existing thinking. Code that rebuilds the system prompt with a mode, the date, or instruction files should stop doing so.

Append your own instructions as a system message, which is a `role: "system"` entry in `messages`. State new values, like the current mode, in the newest turn.

One exception applies: this advice covers your own instructions. Text that other people can edit is handled differently.